**Glossary: five terms from Agent Skill authoring**

On Claude Platform, an Agent Skill packages a main `SKILL.md` file with optional reference files and scripts that Claude opens as a task requires. Authors use the terms below when they write and refine one.

**Default with escape hatch.** A way of recommending tools: name one choice for the normal case and one alternative for the exception. A PDF Skill can default to pdfplumber for text extraction and send scanned PDFs that require OCR to pdf2image with pytesseract. The opposite is an anti-pattern, a confusing menu such as "pypdf, or pdfplumber, or PyMuPDF, or pdf2image". Present multiple approaches only when that is necessary.

**Ignored content.** A bundled file that Claude never accesses. The file might be unnecessary, or the main instructions might signal it poorly.

**Overreliance.** Claude reading the same file again and again. The author should consider whether that material belongs in the main `SKILL.md` instead.

**Solve, don't defer.** The rule that a Skill's scripts deal with error conditions themselves instead of passing them to Claude. This Python function breaks the rule:

```python
def process_file(path):
    # Just fail and let Claude figure it out
    return open(path).read()
```

**Voodoo constant.** A configuration value with no stated reason, a term tied to Ousterhout's law. Two examples to avoid:

```python
TIMEOUT = 47  # Why 47?
RETRIES = 5  # Why 5?
```

Parameters in a Skill's scripts should be justified and documented. When the author cannot say what the right value is, there is no clear way for Claude to determine it.